**Briefing: the Logfire plugin in the Claude marketplace**

*What it is.* Logfire is a plugin listed in the Claude marketplace at claude.com/marketplace/plugins/logfire. The listing names Pydantic as its maker. Its stated job is to add Logfire observability to applications written in Python.

*Two terms.* Observability is the ability to see what a running program is doing from the data that it reports about itself. Instrumentation is the code that produces those reports, and auto-instrumentation means that it is set up for a library automatically instead of being written by hand at each call.

*What it covers.* The plugin's description names four Python libraries that receive auto-instrumentation:

- FastAPI
- httpx
- asyncpg
- SQLAlchemy

These four are not the whole set. The description closes its list with "and more," so further libraries are covered, although the listing does not name them.

*The listing's own words.* In full, the description reads: "Add Logfire observability to Python applications with auto-instrumentation for FastAPI, httpx, asyncpg, SQLAlchemy, and more".

*Adoption.* The marketplace page displays an install count for the plugin, which stood at 1,199 when this briefing was prepared.

*Whose claims these are.* The plugin comes from Pydantic, and the statements about library coverage are those of its marketplace listing.